# Design note: Claude Code notifications from MCP servers, mods, sign-in and agents

The `Notification` hook event in Claude Code is not limited to Claude's own permission prompts. A hook is a user-defined shell command, and its `matcher` can name a notification type that starts with an MCP server, a mod, the sign-in flow or another session.

## MCP elicitation

In an elicitation, an MCP server opens a form for you or asks you to open a browser URL. Four matchers follow the exchange:

| Matcher | Trigger |
| :- | :- |
| `elicitation_dialog` | A server opens an elicitation form, and about six seconds pass without typing |
| `elicitation_url_dialog` | A server asks you to open a browser URL, and about six seconds pass without typing |
| `elicitation_complete` | A server reports that a URL-mode elicitation is complete |
| `elicitation_response` | An elicitation response goes back to the server |

## Mods

A mod that calls `$.ui.notify` fires `plugin_notification`. The hook receives the mod's name as `title` unless the mod set a title itself.

## Sign-in

Completed authentication fires `auth_success`. From v2.1.288, `auth_storage_failure` replaces it in one case: a claude.ai sign-in from a terminal session completes, but Claude Code can't save the new credentials to its credential storage. A hook that matches only `auth_success` therefore does not run for that sign-in.

## Background sessions, teammates and auto mode

One matcher, `agent_needs_input`, has three triggers. A background session that starts waiting on you fires it while agent view is open. A terminal session fires it when it shows an agent team teammate's terminal setup question, which requires v2.1.248 or later, or auto mode's notice about classifier request charges. Those two terminal cases apply once you haven't typed for about six seconds.